**Q: We wrote org-wide custom instructions for @Claude, and now one team wants its own for their Slack channel. Will theirs wipe out ours in that channel?**

They won't. @Claude custom instructions are concatenated in the order org → workspace → channel, as the `config-guide` skill of the claude-tag-troubleshoot plugin explains. The team's text goes on a channel agent scope, a configuration overlay that applies to exactly one channel. Instructions on that scope are appended after its parents' instructions and never replace them. In that channel, @Claude's instructions would begin with the org-level agent's text, continue with the workspace agent scope's text if such a scope exists, and finish with what the team wrote. Your org-wide wording stays in place at the front.